**`mcp-publisher`**

`mcp-publisher` is the official command-line tool for publishing a Model Context Protocol (MCP) server to the MCP Registry. The MCP Registry is currently in preview, which means that breaking changes or data resets may occur before it reaches general availability. Problems found while using it are reported in the GitHub issue tracker at https://github.com/modelcontextprotocol/registry/issues.